**I copied my `request` script onto the machine while the self-hosted Agent Proxy was already up, and nothing is being blocked. What did I miss?**

The self-hosted Agent Proxy looks for its request hook, the executable named `request`, exactly once, at start. A file added afterward wasn't there for that single lookup.

Check two more things. First, the proxy runs a hook only when the `SELF_HOSTED_AGENT_PROXY_HOOKS_DIR` environment variable says where it is. Second, if that folder or the `request` file inside it doesn't exist at start, the proxy still comes up, but without a hook, and logs `agent_proxy_hook_missing`. Look for that entry in the proxy's logs, then start the proxy with the variable set and the file in place.